**Q: I gave a custom role "Always allow" on a Jira tool, so the role should win, right? My member only sees two choices.**

On Claude Enterprise plans, a role grant can't widen access past the organization-wide tool policy. If that policy sets the tool to "Always ask," a role grant of "Always allow" still produces an effective ceiling (the limit on the member's personal approval menu) of "Always ask." The reverse combination gives the same result: a policy of "Always allow" with "Always ask" as the highest grant across the member's custom roles. In both cases the member's personal options are only Needs approval and Blocked. Check the tool's policy under Organization settings > Connectors, then the Connectors tab of the role editor.